**`unsupportedRequestBehavior` and `unsupported_request_behavior`**

`unsupportedRequestBehavior` (TypeScript `@anthropic-ai/sdk` 1.2.0 or later) and `unsupported_request_behavior` (Python `anthropic` 2.2.0 or later) are two spellings of one creation option on the SDK helper for message threads, the beta server-side conversation feature. The value `"continue_unthreaded"` is identical in both and makes the helper send turns without `thread` after a `thread_unsupported_request` error. Other SDK languages have their own spelling.

```typescript
const thread = client.beta.messages.thread({
  model: "claude-opus-5-6",
  max_tokens: 16000,
  unsupportedRequestBehavior: "continue_unthreaded",
});
```